**Q: After my MCP client fetches a prompt, what do I actually have in hand, and what do I do with it?**

You have a conversation that is ready to be fed directly into Claude. In a Python MCP (Model Context Protocol) client, the `get_prompt` method returns messages:

```python
async def get_prompt(self, prompt_name, args: dict[str, str]):
    result = await self.session().get_prompt(prompt_name, args)
    return result.messages
```

By the time `result.messages` comes back, the arguments in `args` have been interpolated into the prompt text. If you requested a "format" prompt with a `doc_id`, the messages carry both the formatting instructions and that document ID. The next step is to send those messages to Claude as the conversation.